**Review season and a tempting shortcut**

Annual reviews are approaching, and a customer support manager has an idea. His company can generate analyses of how his team uses Claude, complete with session summaries and costs. He considers using them to rank agents and decide who gets promoted.

Smart reports, the Claude Enterprise feature behind those analyses, are the wrong tool for that. They aren't designed for evaluating individual performance or making employment decisions, and they should not be used that way. Their purpose is to help an organization understand adoption and plan its investment in Claude. The manager can properly use a smart report to learn what kinds of work the support team brings to Claude, what it costs at list price, where sessions run into friction, and which repeated patterns are worth packaging as shared skills.